# A pairing session on thinking, tool results and the Claude prompt cache

Two engineers are building a streamed parcel-tracking agent on Claude Opus 5.6 through the Messages API, with thinking and prompt caching turned on. Their prompt exceeds the model's 512-token minimum cacheable length.

**Ines:** Claude's first reply held a thinking block and a `tool_use` block. I want the thinking cached, so I'll put `cache_control` on it.

**Dev:** A thinking block can't take that marker. It doesn't need one. When we pass it back with the tool result, it gets cached as part of the request content, and that happens even without explicit markers.

**Ines:** Say our second request has the breakpoint on the first `tool_result`. What ends up in the entry?

**Dev:** The customer's question, the first thinking block, the `tool_use` block and that result.

**Ines:** And the thinking and text Claude writes back?

**Dev:** Those are outside it. A request caches its own content, and the reply isn't part of that.

**Ines:** Does cached thinking drop out of our token budget?

**Dev:** No. Thinking blocks read from cache count as input tokens, so they belong in cost calculations.

**Ines:** Will later user turns break the cache?

**Dev:** Turns made only of tool results won't. A typed message depends on the model: the cache survives only where earlier thinking blocks are preserved. Claude Opus 5.6 preserves them by default.

**Ines:** Where do I verify this in the stream?

**Dev:** Read the `message_start` event for `cache_creation_input_tokens`, `cache_read_input_tokens` and `input_tokens`. Without streaming, they're within `usage` in the response.